**Giving a Managed Agents agent shell, file and search tools**

An agent that must run shell commands, read, write or edit files, or search does not need hand-written tool definitions in Claude Managed Agents. A prebuilt toolset covers bash, file read/write/edit, and search, and one entry in the agent's tool list turns it on. That entry is `{"type": "agent_toolset_20260401"}`, supplied in the `tools` argument when creating the agent through the Python SDK's `client.beta.agents.create`.